An open bill or invoice in Xero, QuickBooks Online or NetSuite may correspond to a blockchain transaction recorded in the TRES ledger. Closing that document against the transaction is AP/AR matching (accounts payable and accounts receivable). Pushing the matched entry to the connected accounting system afterwards is an optional second part of the job. In the TRES Finance plugin for Claude Code, the skill that covers this workflow end to end is named tres-invoice-bill-matching.